**Q: Smallest IAM policy that lets Claude Desktop on 3P users call Claude on Amazon Bedrock?**

A: Two inference actions are enough. In the IAM Identity Center console, create a permission set and give it this minimal inline policy:

```json
{
  "Version": "2012-10-17",
  "Statement": [{
    "Effect": "Allow",
    "Action": [
      "bedrock:InvokeModel",
      "bedrock:InvokeModelWithResponseStream"
    ],
    "Resource": "*"
  }]
}
```

The policy allows `bedrock:InvokeModel` and `bedrock:InvokeModelWithResponseStream` on all resources. It applies to the named-profile and in-app AWS sign-in approaches, which use IAM Identity Center to issue per-user AWS credentials. If you chose the bearer-token or identity provider sign-in approach, skip the permission set. Once it exists, assign it to the AWS account that hosts Amazon Bedrock and add the users or groups who need access.